A log that pairs each tool call with its evaluation and its output draws on two events in Claude Managed Agents (beta). The output is in `agent.tool_result` for a prebuilt tool and in `agent.mcp_tool_result` for an MCP server tool. The evaluation is on the call event, `agent.tool_use` or `agent.mcp_tool_use`, in `evaluated_permission` (`evaluatedPermission` in Java and PHP, `EvaluatedPermission` in C# and Go) and in `evaluation` (`Evaluation` in C# and Go). The log should tolerate calls that lack the second field, since it is not always there.